# Code review: Kubernetes manifests for a Claude API worker using Entra Workload Identity on AKS

A pull request adds a worker to Azure Kubernetes Service (AKS). It will call the Claude API through Entra Workload Identity, which federates a Kubernetes service account with a user-assigned managed identity. The submitted manifests:

```yaml
apiVersion: v1
kind: ServiceAccount
metadata:
  name: claude-inference
  namespace: inference
  annotations:
    azure.workload.identity/client-id: <IDENTITY_OBJECT_ID>
---
apiVersion: v1
kind: Pod
metadata:
  name: inference-worker
  namespace: inference
spec:
  serviceAccountName: claude-inference
  containers:
    - name: app
      image: your-registry/inference-worker:latest
```

**Comment 1: wrong ID in the annotation.** A managed identity has two values that matter here. The annotation takes the Client ID, from `az identity show` with `--query clientId`, because the `azure-workload-identity` webhook reads it to set `AZURE_CLIENT_ID`. The Object (principal) ID, from `--query principalId`, belongs in the Anthropic federation rule as the `oid` claim to match. Change the line to:

```yaml
    azure.workload.identity/client-id: <IDENTITY_CLIENT_ID>
```

**Comment 2: the pod label is missing.** The pod must both run as the annotated account and carry this label under `metadata`:

```yaml
  labels:
    azure.workload.identity/use: "true"
```

With the label and `serviceAccountName` in place, the webhook injects `AZURE_FEDERATED_TOKEN_FILE`, `AZURE_CLIENT_ID` and `AZURE_TENANT_ID`. The first points to the projected service account token, which the cluster's OIDC issuer signs and Entra does not issue.

**Comment 3: drop the webhook install task.** The pull request description lists a manual webhook deployment. On AKS, `az aks update` with `--enable-oidc-issuer --enable-workload-identity` installs it already, and only non-AKS clusters need it deployed by hand.

**Comment 4: check the federated credential.** The credential on the managed identity trusts the cluster issuer for one service account, so its `--subject` must be `system:serviceaccount:inference:claude-inference` to match this namespace and name.